**Uncapping future runs from a typed SDK**

To stop a Claude Managed Agents (beta) deployment from carrying a spend cap, send a null budget in the form your language uses. PHP passes it through request options as `requestOptions: ['extraBodyParams' => ['budget' => null]]`. Java calls `.budget(Optional.empty())`, and Rust calls `.budget(Nullable::Null)`. C# assigns `Budget = null`. Go sets `Budget: param.NullStruct[anthropic.BetaManagedAgentsBudgetLimitParam]()`. All five are the SDK equivalents of the JSON field `"budget": null`, and the deployment accepts a new budget afterward.